A developer building a recipe-scaling tool for commercial kitchens wants old ingredient lookups dropped from long sessions. While filling in the team's routine table of feature properties before adopting anything new, he reaches the columns for data retention and timing of edits.

The feature in question is context editing on Claude Platform, which selectively clears content from conversation history. It is eligible for zero data retention (ZDR), with restrictions applying to Covered Models. His entry should record both the eligibility and that restriction.

On timing, context edits are applied in real time. This holds for tool use clearing (`clear_tool_uses_20250919`), the strategy that would handle his ingredient lookups, and for thinking clearing (`clear_thinking_20251015`). The API edits the context before the prompt reaches Claude. Context editing is in beta, and requests enable it with the header `context-management-2025-06-27`.